A refactor went wrong last week, and Mei, an engineering manager, wants to retrace what happened in the Claude Code session behind it. Her team signs in through Claude Console/API, and so far she has been asking developers to paste in terminal output from memory or scrollback.

Claude Console/API has no audit log support, although Claude Code itself does support OpenTelemetry. Claude Enterprise offers audit logs and the Compliance API, a programmatic interface that includes audit log events. For Enterprise plans, the Compliance API also makes transcripts of local CLI and Desktop sessions available, which is the kind of record Mei wants to read. If her team stays on Console, OpenTelemetry is the option available; audit logs and session transcripts come with Claude Enterprise.